A solo developer builds a language-tutoring app on the Claude API and asks for faster replies without ever saying how much more each task may cost. One speed-up is skipped as too expensive. A bare label saying so would leave him guessing how expensive, and wondering when he set a ceiling.

The options table of a measured latency search, in which many changes are weighed on an eval, handles this case explicitly. When a lever's status is "not tried" for the reason "above your cost limit", the entry includes that lever's price. When the limit applied is the default one, and the user did not name it, the entry also says that no extra cost was agreed.

His row therefore shows the reason, the price and that remark. The cost limit per task is a separate decision from the budget for measuring, so approving test spending did not set it.